**Tracing the `messages` array through one on-demand compaction**

Suppose a trip-planning assistant built on the Claude API has stored six messages in `history`. This trace follows them through on-demand compaction, a beta feature that replaces old messages with a summary.

**Step 1: six messages go out.** The compaction request is not a conversation turn. It submits the history as it currently stands, and the API summarizes each message in the request once. In the Python SDK:

```python
import anthropic

client = anthropic.Anthropic()

response = client.beta.messages.create(
    model="claude-opus-5-6",
    max_tokens=16000,
    betas=["compact-2026-09-04"],
    messages=history,
    compaction={"type": "summarize"},
)
```

The `history` list can be annotated as `list[BetaMessageParam]`, imported from `anthropic.types.beta`.

**Step 2: one block comes back.** A `compaction` block has three fields: `type`, `content` (summary text that a person can read) and `signature`.

**Step 3: two messages go out.** The six originals leave the array. The returned assistant message holding the block sits at the front, and the new user turn comes after it:

```json
[
  {"role": "assistant", "content": [
    {"type": "compaction", "content": "Summary of the conversation: ...", "signature": "EuYBCkQY..."}
  ]},
  {"role": "user", "content": "Now draft day three of the itinerary."}
]
```

Claude receives the summary in the position that the six messages used to occupy.

Two rules govern step 3 and every later request that carries the block. The block is sent unchanged, with its text and `signature` exactly as returned (both are shortened above only for display). The `compact-2026-09-04` beta header is also required again on each of those requests.